**`file_upload` and `BrowserFileUploadInput`**

`file_upload` is a tool in the Claude Messages API's browser toolset that sets the value of a file-input element to one or more files. In its input, `BrowserFileUploadInput`, the `target` must be an element reference (`BrowserRefTarget`). At least one of `paths` or `document_ids` is required to specify the files. The `tab_id` field is optional and defaults to the active tab when omitted. The path below is a placeholder.

```json
{
  "target": { "type": "ref", "ref": "ref_7" },
  "paths": ["..."]
}
```